At a property management firm, office manager Gabriel has told staff to type "check with me before you touch anything" at the top of each request, so Claude pauses before acting in a connected tool or on someone's computer. People forget.

An admin can set this for the firm's Claude Enterprise organization through the approval modes of the unified Claude experience, which merges Chat and Cowork. Turn off all three: Skip all approvals, Automatically approve, and Always allow. Claude then asks before calling a connector or using a linked computer, meaning a member's machine linked through the desktop app.

One exception remains. Shell and file work inside the cloud sandbox, the isolated virtual machine where Claude runs code, doesn't ask for approval, so Gabriel's staff won't see prompts for those steps.